A server can take a request's method or path from a header, for example `X-Original-URL` or `X-HTTP-Method-Override`, so what it routes on may differ from the request line. This matters in two cases for the self-hosted Agent Proxy in Claude Code: a request hook, the operator's executable that blocks or answers requests, whose rules match on method or path, and a Claude Tag bundle that limits methods or paths. In either case, remove the override headers that server honors. Names such as `X-HTTP-Method*`, `X-Method-Override`, `X-Original-*`, and `X-Rewrite-URL` go in the `SELF_HOSTED_AGENT_PROXY_STRIP_HEADERS` environment variable.